**Q: Coming from base models here. Should I treat Claude as a raw text-completion engine that never got assistant training?**

No, Claude is not a bare language model. It is an AI assistant for life and work, built by Anthropic, and it's based on a large language model (LLM) that went through more training after pretraining. That model has already been fine-tuned, meaning trained further on additional data, to be a helpful assistant. It was also trained using RLHF, reinforcement learning from human feedback, a technique that steers a pretrained model toward behavior consistent with human preferences. The assistant training you'd find missing in a base model has been done.